**I'm scripting all of our Claude Tag network rules, and I'd love to manage every Bundle from code, including the one our on-call setup attached. Is that possible?**

Not for every Bundle. Some Claude Tag Bundles can be changed only in claude.ai, and the one that an on-call setup attaches is among them. The Claude Tag API (beta, Claude Enterprise organizations only) can't change these Bundles, so edits to their domain entries, the rules that allow or block Claude's requests to hosts, have to happen in claude.ai. Have your script skip write operations on the on-call Bundle, and plan for the possibility that other Bundles fall into the same category.